`/usr/libexec/claude-desktop-ssh` is where Claude Desktop's remote server and Claude Code are preinstalled on a Linux SSH host. If this folder or one inside it has a wrong owner or mode, work as root: note the versions that the folder holds, delete the folder, and install each of those versions again. Folders above it are a different case. If root doesn't own one of them, or another account can write to it, treat the host as compromised.